Contributors to the Anthropic SDK for C# have one location that the SDK's code generator is stated never to modify. Most of the SDK is generated, and manual patches to its code, although persisted between generations, may run into merge conflicts with generator changes. The place that the generator leaves alone, according to CONTRIBUTING.md in the GitHub repository anthropics/anthropic-sdk-csharp, is the `examples/` directory.